# Decision Guide: Choosing a Starting Point with Vercel and Claude

Vercel is offered on the Claude Marketplace as "Agentic Infrastructure | Powered by Claude," with the stated purpose of deploying AI agents, apps, and websites in seconds with security and governance. Its listing describes one entry point for agents and another for web apps.

**If the goal is an AI agent, start with eve.** The listing calls eve the open source framework for building frontier agents, with plain English and TypeScript as the languages used. One command begins the work with Claude:

```
npx skills add vercel/eve
```

Vercel's listing says the resulting agents ship to production in seconds with Vercel.

**If the goal is a web app, start with v0.** Any of three inputs can begin the process: a prompt, a screenshot, or a Figma file. From that input, v0 produces a working Next.js web app.

**If a v0 app needs further work, pick either tool.** Development can continue in v0 or in Claude.

**If the organization already has an Anthropic commitment, it can be applied here.** Vercel is sold through the Claude Marketplace, and an existing Anthropic commitment can go toward the purchase.

**If the buying route is unclear, ask.** The listing has a "Request to buy" option and directs organizations to contact the team to find the right path.